A deleted or moved starting directory could block startup on macOS and Linux for the process that Claude Code's background sessions need. Background sessions are full Claude Code conversations running with no terminal attached. Version 2.1.246 removed that failure by using the user's home directory as the place from which it launched the background service.